**Worked example: critiquing a checkout screen with the design-critique skill**

This hypothetical case shows how the instructions in the design-critique skill, from Anthropic's Design plugin, apply to one screen.

The skill asks for the design, its context and an optional focus. A designer shares a screenshot as the design (a Figma URL or detailed description would also qualify). For context, which covers what the design is, who it is for and whether the stage is exploration, refinement or final, she writes "This is a checkout flow for a B2B SaaS" and adds that it is in refinement. Her optional focus is "Focus on mobile".

The framework begins with First Impression, covering the first 2 seconds: what draws the eye first and whether that is correct, the emotional reaction, and whether the purpose is immediately clear. Suppose the navigation and the call-to-action button (CTA) draw equal attention.

Five feedback principles shape how that is reported. Being specific means writing "The CTA competes with the navigation" and not "the layout is confusing". Explaining why ties the point to a design principle or user need. Suggesting alternatives means proposing a solution along with the problem. The critique also acknowledges what works, and it matches the stage, since early exploration gets different feedback than final polish.

If recorded as a usability finding, the point goes in this table from the output template, rated Critical (red), Moderate (yellow) or Minor (green):

```markdown
| Finding | Severity | Recommendation |
|---|---|---|
| [Issue] | 🔴 Critical / 🟡 Moderate / 🟢 Minor | [Fix] |
```

A typography, spacing or color inconsistency would go in the Consistency table, whose columns are Element, Issue and Recommendation.